**Get Project Usage and Get Chat Project Usage under a parent key**

Get Project Usage and Get Chat Project Usage are where project names come from when working with Claude Platform usage and cost reports by project (beta, header `analytics-usage-cost-2026-08-24`). Neither can be called with a parent organization's key, even though that key reports usage and cost across child organizations. An integration that holds only the parent key therefore can't look up names this way, and needs each child organization's Analytics API key for those calls.